**We have lots of feedback on a Claude Slides deck. Is there a list, or must I hunt for each marker?**

There's a list. In the header of the artifact panel, the panel beside your conversation, the button next to "Comment" is called "More comment options." Open it and pick "Show all comments" to get every comment in one place. To jump to a particular comment, move to its row and press Return (Enter on Windows). This works for Claude Design designs as well as Claude Slides decks. In Claude Docs, the header's comment button itself shows or hides the list of all comments.